When growth-rate estimates for one market run from 10.6% up to 22.7%, those two extremes are set aside as outliers. Three estimates are left in this example, 16.4%, 17.2% and 19.0%, and they form the central cluster. Their range gives a consensus of 16-19%, with 16-17% as the conservative figure. Dropping the top and bottom values in this way is the method for a compound annual growth rate (CAGR) consensus in `calculation-standards.md`, a reference file of the pitch-deck skill in the Pitch Agent plugin at anthropics/financial-services.